A museum's education team orders gallery slide decks through a small Go app. The developer has added Anthropic's `pptx` Agent Skill to the request's `Container` but left `Tools` empty, and isn't sure where the deck would turn up. Agent Skills on the Claude Messages API need a code execution tool in the request, so the Go SDK call gains this entry:

```go
Tools: []anthropic.ToolUnionParam{
    {OfCodeExecutionTool20260521: &anthropic.CodeExecutionTool20260521Param{}},
},
```

That tool is non-beta and works on `client.Messages.New`. Files that a skill generates are read like any other code execution output. Loop over `response.Content` and find each `anthropic.BashCodeExecutionToolResultBlock` whose `b.Content.Type` is `"bash_code_execution_result"`. Collect every `output.FileID` from `b.Content.Content`. Then pass each id to `client.Files.Download(ctx, id, anthropic.FileDownloadParams{})` and copy the returned `file.Body` to a local file.